An engineer inherited a provisioning script that registers her company's AWS encryption key with the Claude API. The script splits the key's ARN with a regular expression to extract the region, and it also looks up an IAM role to send along. She wonders how much of this she can delete.

Both pieces can go. In the AWS `provider_config` of `POST /v1/organizations/external_keys`, the endpoint that creates an external key config, `region` is optional: when it is omitted, the API derives it from `kms_arn`. The `role_arn` field, which holds an IAM role ARN, is deprecated. The API ignores it, and it should be left out. What remains is the provider `type` and the full ARN of the KMS key:

```json
{
  "provider_config": {
    "type": "aws",
    "kms_arn": "arn:aws:kms:us-east-1:111122223333:key/abcd1234-5678-90ab-cdef-000011112222"
  }
}
```